# Decision guide: where to find Claude for M365 usage and spend

An administrator of Claude for M365, the Claude add-ins for Excel, PowerPoint, Word, and Outlook, can choose a reporting source by answering two questions in order.

## First, how do users connect?

**Through a third-party platform.** If requests route through Amazon Bedrock, Google Cloud Vertex AI, Microsoft Foundry, or an LLM gateway, look to the cloud provider's billing console and the gateway's logging. Usage and spend are tracked there, instead of through the Claude Enterprise Analytics API and the admin console's CSV exports. The second question does not apply.

**With their Claude accounts directly.** Both of Anthropic's reporting tools apply, and the choice depends on the goal.

## Second, what is the data for?

| Goal | Tool | What it provides |
|---|---|---|
| Feeding a business intelligence (BI) or reporting pipeline | Claude Enterprise Analytics API | Usage aggregates per user, per surface, and per organization |
| Tracking spend and charging it back to internal teams | CSV exports of Team and Enterprise plan usage, from the usage analytics dashboard in the admin console | Spend per seat and per surface |

A surface, in both rows, is the place where Claude was used.

The two tools can serve the same company. A request such as "load organization-level usage into our reporting system" points to the API and its aggregates. A request such as "show what each seat cost" points to the CSV export, which carries the per-seat figure together with the per-surface one.